**Questions and answers: Claude classification cookbook and its Promptfoo evaluation**

*What does the classification guide in claude-cookbooks teach?*
Located at `capabilities/classification` in Anthropic's claude-cookbooks GitHub repository, it teaches how to use Claude for classification tasks, especially where business rules are complex and training data is limited.

*What is in the folder?*
There is a main tutorial notebook, `guide.ipynb`; a `data/` folder with files for examples and testing; and an `evaluation/` folder with evaluation scripts that use Promptfoo. Evaluation instructions are in `evaluation/README.md`.

*What must be installed to use Promptfoo?*
The system needs node.js and npm. Promptfoo itself can be installed using npm or run directly using npx, and the cookbook takes the npx route.

*Does the evaluation test the model's raw response?*
It tests an extracted part of it. The `defaultTest` section of the configuration file, `promptfooconfig.yaml`, defines a transform function, written in Python, that pulls out of the LLM response the specific output to be tested.

*Can the checked-in configuration be re-run unchanged on Claude Haiku 5.5?*
It needs an edit first. The configuration in the repository is a recorded temperature sweep on `claude-haiku-4-5`, and the evaluation's README states that current models reject a non-default `temperature`. To re-run the evaluation on Claude Haiku 5.5, the README says to remove the `temperature` lines and compare models instead.